The `ant` CLI can be used with Claude Models on Google Cloud (Anthropic managed) as an alternative to an SDK client. Install or update it to the latest version first. A version that lacks support for this offering ignores the `ANTHROPIC_GOOGLE_CLOUD_*` environment variables, which name your project and workspace. It then either sends the request to the Claude API with any other credential you've set up or fails with an authentication error.